A reason such as `signature_expired`, `signature_invalid`, `signature_file_missing`, `script_missing` or `vendor_unknown` on a failed EDR (endpoint detection and response) install event from Claude Desktop points to a refusal by Claude's virtual machine itself. In that case the install script was never run, and the administrator should review the package and its signature together with the EDR vendor. Claude Desktop labels this failure kind `refused_guest`.